Twelve regional dealerships, each with its own Claude organization under one parent, share a tool that removes expired promotion projects. The developer would rather not store twelve secrets and asks whether a single one can do the work.

With Claude's Compliance API, reach depends on how the key was made. Keys created at admin.claude.com can delete projects in the new projects experience in any organization under the parent organization. Most older keys that work across all organizations can too, though not every one. A Compliance Access Key created in claude.ai after June 2026 deletes them only in the organization it was created in.

A key from admin.claude.com therefore fits, with one limit: an organization's compliance settings can still refuse the delete with a 403 `permission_error`. If `error.details.error_code` is `organization_requires_own_api_key`, that project needs a Compliance Access Key covering only its organization.